An advisory firm whose email runs on Gmail and a firm whose email runs on Microsoft 365 are both covered by Anthropic's Claude for Financial Advisors plugin, which includes a connector to each of those two systems. Neither is ranked above the other. The two names appear as examples of what a firm may use for email, and the file that lists them in the `anthropics/claude-for-financial-advisors` repository on GitHub is `partials/connectors/email-examples.md`.